An infrastructure change at a courier firm breaks the S3 bucket behind its internal route-briefing assistant. The developer figures the missing data will wait somewhere until next week's maintenance window.

It won't wait that long. The workspace uses Enterprise Frontier Safeguards (EFS, in beta) on Claude Platform on AWS, where Anthropic sends Sealed Safety Data, Transcripts and Safety Cases to the customer's own bucket. While that bucket is failing, Anthropic can't write data to it. About 1 day after the data was sent, Anthropic deletes whatever it hasn't recovered.

The right step is to tell the Anthropic account team as soon as you notice the failure. Because the period counts from when the data was sent, not from when someone spotted the problem, part of the day may already be gone.